**My manager hopes the supplier escape chain will get a new supplier qualified faster. Will it?**

No, and the `supplier-escape-to-alternate-source` skill in Claude for Manufacturing says so openly: requalification lead time is what the chain does not move. Qualifying an alternate supplier takes as long as sample parts, first article inspection and PPAP take, which the skill puts at weeks to months. The chain compresses the dead time before anyone starts sourcing, by handing a quality finding over to purchasing. Its value lies in starting early.